**Serving tool calls until Claude has its answer**

Claude may need several rounds of function calls before it can reply, so TypeScript code using the Claude SDK keeps sending the growing conversation. Each round appends two messages: Claude's content under the `assistant` role, then the function outputs as `tool_result` blocks under the `user` role. A `stop_reason` other than `"tool_use"` ends the rounds, and the `text` blocks are then the answer. Written by hand, with `client`, `messages`, `tools` and your own `runTool` function already defined, this is the manual tool-use loop:

```typescript
while (true) {
  const response = await client.messages.create({ model: "claude-sonnet-5", max_tokens: 1024, messages, tools });
  if (response.stop_reason !== "tool_use") {
    for (const block of response.content) {
      if (block.type === "text") console.log(block.text);
    }
    break;
  }
  messages.push({ role: "assistant", content: response.content });
  const toolResults = response.content
    .filter((block) => block.type === "tool_use")
    .map((block) => ({ type: "tool_result", tool_use_id: block.id, content: runTool(block.name, block.input) }));
  messages.push({ role: "user", content: toolResults });
}
```